**Neither the cheapest nor the top scorer by default**

After an `effort` sweep and a model comparison on the Claude API, a team holds several configurations, each with an eval score and a cost per task. Looking at either number alone hides the trade between them. Plotting score against cost per task exposes which configurations are beaten on both measures, and those that remain form the Pareto frontier, the basis for choosing what goes to production. The evidence standard for that cutover is around fifty cases and at least five trials per configuration.